**Model or script, and which script?**

Each tool request in a Claude API response answers two questions about its origin: whether it came directly or from Claude's code, and, for code, which execution run issued it. The second case arises in programmatic tool calling, which needs `code_execution_20260120` or later. A direct request shows `{"type": "direct"}`. One from a script shows `{"type": "code_execution_20260120", "tool_id": "srvtoolu_abc123"}`, where `srvtoolu_abc123` is the `id` of the matching `server_tool_use` block. Both objects are values of the `caller` field, present on all `tool_use` blocks.